**Design note: reference material for an internal coding assistant**

*Context.* Our team is building an assistant that helps engineers write code against the Claude API. We need to decide which Claude Platform material the model ingests, meaning material that is given to the model as input to read, and which material the engineers read themselves.

*Options made for model input.* Claude Platform documentation sets aside two resources for AI ingestion:

1. The **API primer for Claude ingestion**, at https://platform.claude.com/docs/en/claude_api_primer. It is a concise guide to the API, and Claude is its intended reader.
2. **llms.txt**, at https://platform.claude.com/llms.txt. It is an index of the documentation, optimized for large language models (LLMs).

The two do different jobs. The primer is a guide, so it describes the API in brief. The llms.txt file is an index, so it serves as a map of the Claude Platform documentation.

*Decision.* The assistant receives the primer as its short account of the API, and it receives llms.txt as its index of the documentation.

*Material for the engineers.* Our engineers will study the use case guides before they plan a production feature. These are in-depth production guides for building common use cases with Claude, and their overview is at https://platform.claude.com/docs/en/about-claude/use-case-guides/overview. Anthropic groups them with its learning resources, not with the two resources for AI ingestion, so we list them in the team's reading plan instead of the assistant's default input.